**Q: I'm new to this, so bear with me. In the healthcare fraud-detection skill from Anthropic's GitHub repo, where do I record when someone was covered and when their coverage stopped? I can't tell if that's one row per member or something else.**

That history lives in the `enrollment` table, which the skill's canonical schema treats as the coverage timeline. Its unit is the contiguous coverage span, so there is one row per span rather than one per member, and the same person can appear on several rows. The table has seven columns: `bene_id`, `plan_id`, `program`, `enrolled_state`, `effective_from`, `effective_to` and `term_reason`. The `effective_from` and `effective_to` columns bound the span. The one-row-per-person table is `members`, keyed on `bene_id`.